The platform lead at a logistics company has an internal Claude Code plugin for deployment checks. Forty engineers should be able to install it, outsiders should not, and she doesn't want to pass files around in chat.

Her own marketplace fits. A marketplace is a JSON catalog of plugins, and running one takes a git repository or other host holding a `.claude-plugin/marketplace.json` file that lists the plugin. Access follows the repository: anyone who can reach it can install, and it may be a private repository that her team is able to clone. Engineers then install the plugin by name and update it with a command.

She should tell them that automatic updates are off on this route. A new version she pushes does not arrive by itself; engineers fetch it with `claude plugin update`.